While reading server logs, a site reliability engineer named Callum wants to know which requests to expect when a customer's employee uses his company's Claude connector with no approval screen involved.

That case is the Enterprise Managed Auth token exchange, available on Claude Team and Enterprise plans. The user is already signed in to Claude when it begins. Claude sends `POST /token` to the connector's authorization server with the jwt-bearer grant and the signed JWT assertion, also called the identity assertion. After validating it, the authorization server returns an `access_token` to Claude. Claude then sends the tool call to the MCP server with that `access_token` as a Bearer token, and the MCP server returns the tool result. Callum should see the token request on the authorization server first, followed by tool calls on the MCP server.